At a game studio, an internal chat bot answers questions like "which files mention `PlayerInventory`?" by running one text search. Artists complain that it feels slow for something so small, and the tools engineer, Mei, sees it using more tokens than such a lookup seems to merit.

The bot runs on the Claude Agent SDK for TypeScript, and the setting to change is `effort`, which controls how much reasoning Claude applies to each response. For simple, well-scoped work, such as listing files or running a single grep, the recommendation is a lower level, which cuts both cost and latency.

Mei sets `effort` to `"low"` in the top-level `query()` options. That level gives minimal reasoning and fast responses, and it is meant for file lookups and directory listings. The change works only if the bot's model supports the effort parameter, which not all models do.